A backend developer finds that he cannot switch off the sandbox around shell commands in his desktop coding sessions, and he suspects a bug.

The behavior comes from `allowedEgressHosts`, the managed list of reachable hosts in Claude Desktop on 3P (third-party deployments). In Code, any list other than `*` locks any shell sandbox on. Leaving the key unset locks it as well, with one exception: the app is set up only by a local file and `blockReadsOutsideWorkingDirectories` is off.

His administrator may see different results on machines that also carry Claude Code managed settings. Those settings usually win over this lock unless they include `parentSettingsBehavior: merge`. When the sandbox state differs between devices, checking for Claude Code managed settings and that value is a sensible step.